Suppose a bioinformatician is writing a script to collect what comes back after one trial has been summarized, and she needs to know how many pieces to expect and what they are called. In the Clinical Trial Forecast skill, from the anthropics/life-sciences GitHub repository, the `trial_checklist_condense` prompt asks Claude for four outputs:

- `analysis_markdown`, the trial's analysis document, at most 2,500 words
- `card_markdown`, the trial card, at most 250 words
- `key_facts`, a list
- `gaps`, a list

The two Markdown pieces serve different readers: the analysis gives a narrative for each worker group, while the card is packed with numbers because cards are what later agents search. The prompt requests the lists in its final line: "Also return `key_facts` (list) and `gaps` (list)." Her script should handle two texts and two lists.